Marisol's offboarding script lost its network connection halfway through a run, and she could not tell whether a federation rule had been switched off for the analytics workspace. Her workaround was a local text file recording each finished step, so that no request would ever be sent twice.

That bookkeeping is unnecessary for the Claude API's Remove Federation Rule Workspace endpoint, because it is idempotent. The request `DELETE /v1/organizations/federation_rules/{federation_rule_id}/workspaces/{workspace_id}` succeeds even when the rule's enablement for that workspace was already removed. Marisol can simply rerun the step.

A successful response therefore does not tell her whether this call or an earlier one did the removal; it echoes the `workspace_id` named in the delete request. Each attempt still needs an OAuth access token with the `org:admin` scope, as Admin API keys are not accepted.